**Q: What sorts of privacy questions can the `/legal-response` command in Anthropic's legal plugin handle?**

The legal-response skill, part of the Legal Productivity Plugin in Anthropic's knowledge-work-plugins GitHub repository, generates replies to common legal inquiries from configured templates. Its privacy inquiry category has five sub-categories:

- Cookie/tracking inquiry responses
- Privacy policy questions
- Data sharing practice inquiries
- Children's data inquiries
- Cross-border transfer questions

You select the category with the inquiry type `privacy` or `privacy-inquiry`:

```
/legal-response privacy
```

Data subject requests, meaning requests to access, delete or correct personal data, are a separate category invoked with `dsr` or `data-subject-request`. The command assists with legal workflows but does not provide legal advice, and qualified legal professionals should review generated responses before they are sent.